An observability engineer adds a logging sidecar to the agent sandbox template by copying the `fetch` container's mounts and environment variables. The preflight checks of `cma-dispatcher`, running on the claim path (`-claim-mode sandbox_claim`), now reject the template.

On that path a CMA session's pod proves its identity with a projected service-account token, which belongs to `fetch`, the container that collects the work item. No other container, init containers included, may mount the token volume or the CA under any volume name, or set `CMA_DISPATCHER_URL`, `CMA_SA_TOKEN_FILE` or `CMA_CA_FILE`. She must strip those from the sidecar.

The same check requires a `worker` container and a `fetch` container that mounts the projected token volume. The pod leaves `shareProcessNamespace` unset or false and sets `automountServiceAccountToken: false`. No container may read a Secret of type `kubernetes.io/service-account-token`.